Two analysts at a retailer want the same sales charts. Hana's Claude setup is connected to the company's data warehouse, while Oli has only a spreadsheet export. Each asks how their numbers will reach the finished page. The `/build-dashboard` skill in the Data Analyst plugin (`data`) of Anthropic's anthropics/knowledge-work-plugins repository handles both routes. When a data warehouse is connected, as for Hana, Claude queries the necessary data and embeds the results as JSON, a plain-text data format, inside the HTML file. When data is pasted or uploaded, as for Oli, Claude first parses and cleans it and then embeds it as JSON in the dashboard. The two paths differ only in how the data is obtained; both end with the figures stored in the HTML file itself.